A nightly job at a maker of Claude-powered warehouse inventory software is about to be pointed at the staff organization that an admin created an hour ago. The engineer assumes the new organization already stores nothing, just like the one that carries customers' traffic.

That assumption may be premature. The new organization is an internal organization, the separate one for staff use of Claude, created in the Verification Portal as part of getting Enterprise Frontier Safeguards (EFS, in beta) on Claude Platform. When the portal says it copies zero data retention (ZDR) to the organization being created, there is a wait until Legacy zero data retention (Legacy ZDR) is on there. Any request sent from the new organization before that point is retained.

The engineer should leave the job switched off until Legacy ZDR is on. The company's other organizations aren't affected while it waits.